# Test plan: verifying a Python wrapper around agent updates

Our helper library wraps `client.beta.agents.update` for Claude Managed Agents (beta, header `managed-agents-2026-04-01`). An agent is a versioned configuration, so the tests check both values and version numbers.

**Case 1: metadata merges by key.** Store the keys `team` and `tier`, then send only `tier` with a different value. Expect `tier` to change and `team` to remain. A key that wasn't stored before is added, and only a `null` value removes a key.

**Case 2: the wrapper must forward `None`.** A helper that drops `None` arguments would break this call, where each `None` does a separate job:

```python
cleared_agent = client.beta.agents.update(
    agent.id,
    description=None,
    metadata={"team": None},
    multiagent={"type": "multiagent_20261001", "workflows": None},
)
```

Expect an emptied `description`, no `team` key in `metadata`, and `workflows` back at its default, meaning dynamic workflows are on.

**Case 3: an unchanged update creates nothing.** Send values that the agent already has, without `version`. No-op detection should hand back the existing version and mint no new one. Add a variant with a stale `version`: it returns a 409 even though the fields match the stored values.

**Case 4: the history agrees.** Capture the version history before and after case 3 and assert that the two captures are equal.

```python
for version in client.beta.agents.versions.list(agent.id):
    print(f"Version {version.version}: {version.updated_at.isoformat()}")
```

The history is paginated and the SDK can fetch every page, so the test needs no paging logic of its own.